A backend engineer believes she has fixed a bug that appears when several copies of the healthcare plugin's contracts engine start at once. She ran it one time, it passed, and she asks whether that is enough to merge.

It isn't. The contracts `verify` skill in anthropics/healthcare states: "Concurrency changes need racing, not single runs". She should spawn at least 16 servers in the background with `&`, against both a fresh and a warm database, for at least 60 trials each.

The shell matters. The skill says to use `/bin/bash`, because zsh backgrounding under the CC sandbox emits bogus `nice(5)` failures.

For reproduction evidence on the Desktop side, she searches the log for one term:

```
grep LocalMcpServerManager ~/Library/Logs/Claude/main.log
```